**Asked for five file IDs, got four, no error**

*Using `ids[]` on the Claude API's `GET /v1/files`. I expected an error for the file a teammate deleted, but the call succeeded with one item missing. Why?*

That's how List Files treats the `ids[]` filter, the query parameter that restricts results to the IDs you name. Any ID that doesn't resolve to a visible file is dropped from the results silently, and deleted files fall into that group. You won't get an error for the missing entry.

To detect gaps, compare the `id` values in the returned `data` array with the list you sent. Whatever is absent didn't match a visible file.